Finding out whether a place is open, confirming its hours or availability, getting a specific question answered and booking a table are all errands that can be handled with a phone call to a business. One Claude marketplace listing names these four as uses for its plugin, which calls US businesses with an AI caller. That listing belongs to PlaceCall.